`dashboard_crc:read:admin` and `dashboard_im:read:admin` are Zoom classic OAuth scopes for Dashboard data that each have one associated API. According to the classic-scopes reference in the partner-built Zoom plugin for Claude, the first views all users' usage statistics of CRC and is tied to Get CRC port usage. The second views all users' usage statistics of team chat messages and message types, and its API is Get chat metrics.